The brand-guidelines skill in Anthropic's anthropics/skills repository uses font size to identify headings. Text of 24pt and larger counts as a heading, and the skill applies the Poppins font to it. Body text is given the Lora font instead. The threshold is inclusive, written in the skill as "24pt and larger" and as "24pt+", so text at exactly 24pt is styled with Poppins.